**Q: New to the Code tab in Claude Desktop. If I run out of usage mid-task and send another message anyway, does it just error out?**

It's held instead. Claude Desktop v1.46388.1 (2026-09-04) added a queue in Code for messages sent while your 5-hour usage limit is reached. Rather than failing, they wait above the composer, the box where you type. From there you can edit a waiting message, cancel it, or send it when you're ready.

A later release, v1.49585.0 (2026-09-08), added automatic sending: messages held after you hit the 5-hour limit send when the limit resets, and you can still edit, cancel, or send them early.